"Saved 2 memories" and "Recalled 2 memories" are examples of messages that Claude Code shows during a session. They refer to auto memory, the set of notes Claude writes for itself based on your corrections and preferences so that knowledge carries over between sessions. When a message like either of these appears, Claude is updating its auto memory or reading from it.